Adding a tool definition on the fifth turn of a conversation, then sending the earlier thinking blocks along with the new request, leads to a 400 error on Claude Fable 5.2. Rewriting `system` or altering a previous message has the same result. What rejects these requests is the prefix check, which covers `system`, `tools` and earlier messages and which every request to Claude Fable 5.2 goes through.